**Starting over with Claude Code's auto mode defaults**

*How do I wipe my auto mode customizations? And will that clear the rules my admin pushed too?*

Run the reset subcommand:

```bash
claude auto-mode reset
```

It removes the `autoMode` section, which configures the classifier that reviews tool calls in auto mode, from your user settings file, `~/.claude/settings.json`. Before writing, it summarizes what will be removed and asks `Reset auto mode configuration to defaults?`. To skip that confirmation, pass `--yes`:

```bash
claude auto-mode reset --yes
```

Your admin's rules stay if they're in managed settings. Reset changes only `~/.claude/settings.json`, so `autoMode` rules from managed settings or from the `--settings` flag still apply afterwards.